Before sending a new set of Claude instructions to her deal team, a private equity vice president wants some assurance that nothing basic is broken, such as a missing field or a badly organized folder. She does not want to inspect every item by hand.

The `package_skill.py` script, part of the skill-creator skill in Anthropic's anthropics/financial-services GitHub repository, does the inspection automatically. A skill is a folder containing a SKILL.md file and optional resources, and the script validates it before packaging it. Four areas are checked:

- YAML frontmatter format and required fields
- Skill naming conventions and directory structure
- Description completeness and quality
- File organization and resource references

The required frontmatter fields are `name` and `description`. She needs no separate validation command, since the checks run as part of packaging:

```bash
scripts/package_skill.py <path/to/skill-folder>
```